The custom browser tool in Anthropic's `browser-use-demo` quickstart (part of `claude-quickstarts`) gives Claude two ways to target an element on a page: a `ref` parameter, which is an element reference, or a coordinate parameter. Its smart scrolling moves to a specific element or in a specific direction. Page search finds text and highlights it. Visual capture takes screenshots and can also capture zoomed regions of the page.